The Claude Code VS Code extension and the Claude Code JetBrains plugin embed the coding agent directly in your editor. Both run the same agent, with the same model and the same features, so you don't need to switch over to the terminal. To install either one, search "Claude Code" in your editor's extension marketplace and hit install.